Every release of a museum's exhibit-map web app gets checked by hand: someone clicks through each gallery screen, types into the search box and looks for broken layouts. The agency that builds it wants Claude to do that walkthrough, and the only way in is the visual interface.

Computer use is the Anthropic-provided tool on the Claude API for interacting with GUIs, web apps and other visual interfaces. Claude takes screenshots to see what is on screen, then issues mouse and keyboard commands to act on it.

The agency can choose where it runs. Self-hosted computer use is client-side, which means the agency runs the environment that the clicks and keystrokes land in. Anthropic-hosted computer use is server-side and runs on Anthropic infrastructure. An agency that already keeps a test machine with the app loaded could take the self-hosted route.